**Q: How much data does the Amass Connector put in front of Claude? Ballpark is fine.**

More than 60 million records, by the count in its Claude marketplace listing, which gives the figure as 60M+ cross-linked life science records. Amass says Claude can search and reason across all of them from a single connector. The record types it names include peer-reviewed publications, conferences, clinical trials, drugs, genes, regulatory approvals and patents. The 60M+ number covers the whole collection, so it is larger than the figure for any one dataset inside it; the publications and conference abstracts dataset, BioMedCore, is listed at 43M+ records.